`request-id` and `apim-request-id` are request identifiers that Claude in Microsoft Foundry returns in HTTP response headers for debugging and tracing. The `apim` prefix refers to Azure API Management. Give both values when you contact support, because together they help teams quickly locate and investigate a request across Anthropic and Azure systems.